The `web_fetch` tool of Claude Managed Agents (beta) will not open a URL whose only appearance is in one of six places: the system prompt, the agent's configuration, Claude's own output, output from `bash` or the other sandbox tools, an MCP tool result, or a file attached to a user message. The configuration exclusion covers entries in `allowed_domains`, the tool's domain allowlist, so allowing a site does not count as the URL having appeared. When the agent has to fetch an address the session has not yet seen, send it in a user message.